**Jurisdiction entries in the entity-compliance tracker**

A jurisdiction entry sits under an entity in `compliance-tracker.yaml`, the file maintained by the entity-compliance skill of Anthropic's claude-for-legal corporate-legal plugin. It names the `state`, says whether the entity's `qualification` there is domestic or foreign, gives the `qualified_date`, and lists `filings`. The `agent_managed` flag defaults to false and is set true for international entities where a local agent, named in `local_agent`, handles compliance.

```yaml
    jurisdictions:
      - state: "[state]"
        qualification: "[domestic / foreign]"
        qualified_date: "[date or null]"
        agent_managed: false   # set true for international entities where a local agent handles compliance
        local_agent: "[name or null]"
        filings:
```